Canned test prompts all pass, yet dispatchers at a courier company keep reporting that Claude's route summaries surprise them. The developer who maintains the instructions needs a routine for improving them.

Those instructions form an existing Agent Skill, and the routine is an observe-refine-test cycle with two instances of Claude. Claude B has the Skill loaded and does the work, while Claude A helps refine the Skill.

1. Give Claude B actual tasks from dispatch, not test scenarios.
2. Note where it struggles, succeeds or makes unexpected choices.
3. Share the current `SKILL.md` with Claude A and describe the observations.
4. Review Claude A's recommendations and update the Skill with its refinements.
5. Test again with Claude B on similar requests.

The developer repeats the cycle as new scenarios come up, so each revision rests on real agent behavior instead of assumptions.